The finance director of a manufacturing company has been told by the company's bankers that drafting of the sale document starts next week. He wants to collect everything in advance and asks what files will be requested.

If the bankers use the cim-builder skill from Anthropic's Investment Banking plugin (anthropics/financial-services on GitHub), its first step tells Claude to ask for the available inputs for the Confidential Information Memorandum (CIM). There are eight:

- management presentations
- historical financials covering 3-5 years
- the budget or forecast
- the company website and marketing materials
- customer data, anonymized if needed
- the org chart
- prior presentations or board decks
- a quality of earnings report, if one is available

The last item is conditional, so he only provides a quality of earnings report if the company has one.